Adding session transcript retrieval to an integration that already reads Claude Enterprise chats through Anthropic's Compliance API involves no new key. Whether the session ran in the cloud (remote session endpoints) or on a user's machine or in a Claude add-in (local session endpoints), only Claude Enterprise content is served, and the credential stays the existing Compliance Access Key that carries `read:compliance_user_data`.